A status badge for a Claude Managed Agents session might read "working", "waiting", "retrying" or "ended", and each label has a matching webhook. Any move into `running` sends `session.status_run_started`. Waiting for input, or a pause at the session budget, sends `session.status_idled`, although a call that waits on you might not trigger it when async tools are in use. An automatic retry after a transient error sends `session.status_rescheduled`. The end of the session, whether it completed or failed, sends `session.status_terminated`.